A design element registered for a trial, or the framing in a press release, is something the sponsor has disclosed and never counts as an observed fact. A forecast report keeps that line visible, so its reader can always separate cited facts from estimates, assumptions and sponsor plans. Anthropic's Clinical Trial Forecast skill, found in the anthropics/life-sciences repository, states this in its report style guide under the label "Facts versus ideas".